**Q: Our Claude Code tool events don't show which Bash commands ran. What turns that on? And with it off, MCP names never appear, correct?**

Set `OTEL_LOG_TOOL_DETAILS=1`, which is disabled by default. Claude Code then logs tool parameters in tool events and span attributes: Bash commands, MCP server and tool names, skill names, user-authored workflow names and tool input.

```bash
export OTEL_LOG_TOOL_DETAILS=1
```

Your second assumption has two exceptions. Some span attributes, such as `tool_name`, carry MCP server and tool names whatever value you set. Also, in sessions that Claude Desktop owns, `tool_decision` and `tool_result` events still include `mcp_server_name` and `mcp_tool_name` for Claude Desktop's in-process servers.